Adding interactive UIs or long-running work to the Model Context Protocol (MCP) has a formal route that leaves the core protocol unchanged. That route came with MCP's fifth spec release, announced in the Claude changelog on July 28, 2026, and it takes the form of a versioned extensions framework. Both MCP Apps and Tasks are shipped under it.